**Q: I keep seeing Webflow mentioned alongside Claude. What is Webflow, and what's the link between the two?**

According to the Webflow listing on the Claude marketplace, Webflow is a visual platform for building and running professional websites. The link is Webflow MCP, which connects Claude directly to that platform. Once connected, you describe a change in plain language and the agent carries it out in your actual Webflow site. It works from the design system, content and data that the site already holds. The listing groups the connection's uses into four areas: designing and building pages, managing content at scale, adding motion and interactivity, and analyzing traffic.